`/apps/chat/projects` is a Claude Enterprise analytics endpoint that does not support the product dimension, the dimension that identifies which Claude product (such as `chat` or `claude_code`) produced activity. A request to it is rejected if `group_by[]` contains `product` or if `filter[]` contains a `product` entry. This differs from the beta Get Skill Usage endpoint (`/v1/organizations/analytics/skills`), which accepts `product` in both parameters.